A user with a live deal who has just finished the cold-start interview of Anthropic's corporate-legal plugin is pointed to one command first, because it shows immediately where the plugin fits in the workflow. That command lists outstanding conditions, documents, consents and filings with the critical path, and its name is `/corporate-legal:closing-checklist`. Once a deal has closed, a phased workplan, tracking of consents and contract assignment at scale come from `/corporate-legal:integration-management`.